# What can be undone? Plugins API actions ranked by reversibility

Write calls in the Claude Enterprise Plugins API differ widely in how much can be taken back.

**Reversible: withholding an organization-owned plugin.** Set its organization-wide installation setting to `not_available`. Members of a group that has its own setting follow that setting instead, so read `GET /v1/organizations/plugins/{plugin_id}/installation_settings` and remove each group setting or make it `not_available` too. Send the writes in sequence. Removing the organization-wide setting later returns the plugin to its marketplace's default. A plugin already in a Claude Tag Bundle keeps loading there regardless.

**Repeatable: a served-version change that returned `5xx`.** The version members receive might have changed anyway. Resending is safe, with backoff and a limit of your choosing. Get the plugin and read `served_version_id` before you stop.

**Partly permanent: any successful served-version change.** Another version can be chosen later, but the pin stays. Naming the version already served counts too: an unpinned plugin becomes pinned, and later uploads are not served automatically. On a pinned plugin with no version waiting, the same request alters no field, records no event and skips the scan check, yet it sets the pin through the API, which no field reveals.

**Permanent: `DELETE /v1/organizations/plugins/{plugin_id}`.** Once `"type": "plugin_deleted"` comes back, the plugin, every version and all files have left every read. A single version cannot be deleted, and a plugin in a Git-synchronized marketplace returns `400` (remove it from the repository, or remove the marketplace in claude.ai). An organization-owned plugin's installation settings go with it.

For a member-owned plugin, deletion is the only way to withhold it through this API, and only in a `manual` marketplace. It works after the member has left, withdraws the shares, and removes the plugin for its owner as well.